**Q: Starting from nothing: no Slack link to Claude yet. My plan is to bootstrap the whole thing from a CI job using the Claude Tag API. Any blockers?**

One. The Slack connection can't be created from CI through this API, because connecting a workspace is among the tasks that remain in claude.ai. The Claude Tag API (beta, Claude Enterprise organizations only) expects Claude Tag, the feature that puts Claude in Slack as a teammate, to be set up already with at least one Slack workspace or an Enterprise Grid.

Order the work accordingly: have someone complete Claude Tag setup and connect Slack in claude.ai first. Once that link exists, your job can take over listing the connected workspaces and setting up channels.